A coffee roaster trades under his shop's name, but his payments account reports a different formal company name. He wonders whether the mismatch will be read as the wrong account and halt his collections. The invoice-chase skill in Anthropic's small-business plugin anticipates this with Airwallex. The `get_account_details` tool can return a legal name that does not match the owner's business, while the account nickname does match.

For that reason the skill tells Claude to confirm the account by the nickname or by identifiers before treating it as the wrong account. It also tells Claude not to stop the run on the legal name alone. If the roaster's nickname or identifiers check out, the unfamiliar legal name is no reason to end the run.